**Q: I keep seeing "compaction" mentioned for agents that operate a desktop. What does it actually do?**

LLM-based compaction means summarizing the full conversation before discarding it, instead of silently dropping old images. As Anthropic describes it in "Best practices for computer and browser use with Claude" (May 13, 2026), the summary preserves four things: what happened, what the user asked for, what has been completed, and where to resume. The computer use agent also keeps a few recent screenshots next to the summary, so it can still see what it is currently looking at when it picks the task back up.